Whether an application reaches Claude through Microsoft Foundry, through Claude Models on Google Cloud in its Google managed or Anthropic managed form, or directly through the Claude API, it can ask for responses that follow a schema. The same is true on Claude Platform on AWS, Amazon Bedrock and Amazon Bedrock (bedrock-runtime). On each of these platforms the feature, structured outputs, has stable status.